**Automatic Transform Mode (Tines)**

Automatic Transform Mode is a feature of the Tines workflow automation platform that performs complex data transformations without code. It is powered by Claude Haiku, which Anthropic's case study names without a version number. Users compose sophisticated data manipulations by describing them in natural language. The case study says this eliminates the dependency on engineering resources for complex data manipulation.